In roughly five minutes, without signing up, paying, or identifying themselves, a person can build a personal plan for moments when thoughts of suicide or self-harm come up. The process moves step by step, and its contents are the person's own choice. The safety plan tool that Claude's crisis support resources point to comes from Koko, a nonprofit whose mental health tools are free and anonymous.